**Numeric suffixes on Claude tool classes in C#**

Tool classes in the Anthropic C# SDK for the Claude API end in an eight-digit suffix, and the suffix is part of the class name. Two classes can share a stem and still serve different features or deployments, so the digits have to be matched to the use.

Web search shows a split by model and platform. `new ToolUnion(new WebSearchTool20260318())` declares the variant with dynamic filtering, meant for Claude 4.6 and later models, with Fable and Mythos among them. `WebSearchTool20250305()` is the class for older models, for Vertex, and for Foundry deployments hosted on Azure. Web search is non-beta.

Code execution shows a split by feature. Agent Skills pair `CodeExecutionTool20260521` with a `ContainerParams` containing `Skills = [new SkillParams { ... }]`; the output is then retrieved by calling `client.Files.Download(fileId)` and `ReadAsStream()` on its response. Programmatic tool calling uses `CodeExecutionTool20260120`, together with `ToolResultBlockParam` and `ContentBlockParam`. Both features run on the non-beta `client.Messages.*` path.

The memory tool, also non-beta, is `MemoryTool20250818`:

```csharp
using Anthropic;
using Anthropic.Models.Messages;

AnthropicClient client = new();

var message = await client.Messages.Create(new MessageCreateParams
{
    Model = "claude-opus-5-6",
    MaxTokens = 1024,
    Tools = [new ToolUnion(new MemoryTool20250818())],
    Messages = [ new UserMessageParam { Content = "Hello, Claude" } ],
});
```

The advisor tool carries a prefix as well as a suffix. `BetaAdvisorTool20260301` is a beta type, so a request that includes it goes through `client.Beta.Messages.*` and uses the `MessageCreateParams` from `Anthropic.Models.Beta.Messages`.